A bicycle maker set up its own bucket and reviewers for Claude traffic, then launched an internal parts-sourcing agent on Claude Managed Agents. Writing the handover notes, a developer types that the agent's conversations fall under that arrangement too.

That line needs correcting. The arrangement is Enterprise Frontier Safeguards (EFS) on Claude Platform, which allows an organization to bring its own storage and do its own review. EFS doesn't cover Claude Managed Agents session data. Anthropic stores each session's data, including its prompts and responses.

The notes should therefore list session data as stored by Anthropic. They can add why sessions run at all: EFS workspaces always have Anthropic Human Review off, and sessions then require direct use of Claude Platform, EFS for the organization's own use, and no user profile attached.